Amara maintains an open-source library and often works through Claude Code on the web. Commits and pull requests made there carry a link back to her claude.ai session, and she has been editing PR descriptions by hand to keep them in the project's tidy format.

A setting handles this. Claude Code 2.1.183 (June 19, 2026) added `attribution.sessionUrl`, which lets her omit the claude.ai session link from commits and PRs. The release described it for two kinds of sessions: web sessions and Remote Control sessions. Both match how Amara works, since she also uses Remote Control when she is away from her desk.

With `attribution.sessionUrl` configured to omit the link on version 2.1.183 or later, she no longer has to strip the session URL out of each commit message and pull request herself.